Studying FDA-approved hypertension drugs for their molecular properties and potential side effect patterns involves several steps that Claude can be asked to perform. It can look up approved medications in FDA drug databases, compute molecular descriptors, predict pharmacokinetic profiles with drug property models and examine structure-activity relationships, which can point to drug repurposing opportunities. The tools to name in such a request are OpenFDA and ADMET-AI, both part of the ToolUniverse integration that installs as a desktop extension in the Claude Desktop App.